**What Claude Code needs written down**

Claude Code begins each task by reading the code in the repository. From that reading, Claude picks up the file layout, the conventions, the test framework and the way existing components are built, usually faster than a developer could explain them. Notes that repeat those things add little.

Two kinds of information are worth writing down. The first never existed in the repo, such as a decision the team reached in a meeting, a deploy process that one person carries in their head, or the environment variable the integration tests depend on. The second is in the repo but takes a few minutes of digging, which Claude would repeat at the start of every session.

Two questions sort a candidate note. Could Claude find this by reading the code? Would it actually go and look? When both answers are yes, the note is left out.

The test matters most for `CLAUDE.md`, the instruction file that Claude Code loads into every session. Each line in it draws a little of Claude's attention on every task, including tasks the line has nothing to do with. A short file therefore works best, and the recommended length is under 200 lines.

Four categories of content pass the test:

- **Ways to confirm work:** the exact test, typecheck and lint commands, plus how to run a single test file.
- **Misleading code:** an old pattern that appears everywhere but that new code must not copy, or a directory that looks unused but isn't.
- **Decisions outside the repo:** which error helper the team chose, how deploys work, what needs a migration review.
- **Repeated corrections:** anything you have already had to correct twice.